Claude artifacts should be saved before an account is deleted or closed. Artifact links from a data export can't be opened afterward. The export that Anthropic emails when a personal account closes is no substitute, because it contains no copies of artifacts. It may list them as links, but users shouldn't rely on those links to open.